# Worked Example: Updating CLAUDE.md Files in a Monorepo

Suppose a maintainer of a monorepo has added a package and wants the repository's CLAUDE.md files, which help a Claude session understand the project, to reflect it. The templates in the claude-md-improver skill, from Anthropic's claude-md-management plugin, give a layout for both levels.

The top-level file follows the Monorepo Root template: the monorepo name and description, a Packages table whose columns are Package, Description and Path, a Commands table, and Cross-Package Patterns for shared patterns and generation or sync patterns. The maintainer adds a row for the new package. The Commands table uses Command and Description columns, and the skill's recommended version covers installing dependencies, starting the development server, the production build, running tests, and linting or formatting code.

The new package gets its own file from the Package/Module template, which is meant for packages within a monorepo or distinct modules:

````markdown
# <Package Name>

<Purpose of this package>

## Usage

```
<import/usage example>
```

## Key Exports

- `<export>` - <purpose>

## Dependencies

- `<dependency>` - <why needed>

## Notes

- <important note>
````

Before saving, the maintainer applies the skill's four update principles. To be specific, the new row uses the package's actual path and the table uses real commands from the project. To be current, each export and dependency is verified against the actual codebase. To be brief, each entry takes one line where possible. To be useful, the maintainer asks whether each line would help a new Claude session understand the project.